**`content[0]` has no `text` in a Claude API response with thinking**

*I've always read Claude's answer from the first content block. Now that code crashes because there's no text on it. Did the response lose its answer?*

The answer is still there, but it is no longer first. When a Claude response includes thinking, it opens with a block of type `thinking`, so `content[0]` has no `text` field. Stop relying on position. Select blocks by their `type` and read the answer from the ones whose type is `text`.

In Python, given the response's `content` array parsed from JSON into a list of dictionaries:

```python
answer = "".join(
    block["text"] for block in content if block["type"] == "text"
)
```

This works whether or not a thinking block is present.